About two months separate November 23, 2026 from January 22, 2027, and that gap is the span between deprecation and retirement for one Opus model on the Claude API. The earlier date is when the model became deprecated, and the later one is when it retires. The model is Claude Opus 4.5, which was first released on November 24, 2025.